**I'm new to this and signed in to our self-hosted Claude Managed Agents console. How do I get an agent to actually do something?**

Create an agent, start a session, and send a message:

1. In the sidebar, select **Agents** and click **Create agent**. Pick a starting point such as **Blank agent**, enter a name, and click **Create agent**. The agent's page opens.
2. On that page, click **Start session**, select an environment, and click **Create session**. The session's page opens.
3. Type a message in the box at the bottom of the page and send it. The page updates as the agent works.

For a blank agent, choose an environment that a worker is polling, because built-in tools such as `bash` run on a worker.